Going from "something looks off" to a code fix without leaving the editor is the outcome Raindrop promises for users of its MCP server on the Claude marketplace. The route it names is delegation: the user passes the investigation from their coding assistant to an investigator built for AI applications. That investigator, which the company calls an expert, is Raindrop Triage.